**Which directory a link starts from when MCP skills nest**

An MCP client may arrive at an inner `SKILL.md` through an outer Agent Skill or by some other route, and the relative links in that inner file resolve identically either way. They never start from the outer skill's folder. Under SEP-2640, the Final Skills Extension of the Model Context Protocol created 2026-04-23, the base is the directory holding that particular `SKILL.md`, which is the nested skill's root.